Arguments at game night are what a board-game rules referee app is meant to settle. Players ask a question, and the app sends it to the Claude API along with the rulebook. Occasionally a ruling mentions a rule that nobody can find, so the developer has been checking answers against the rulebook by hand.

Invented content of this kind is a hallucination, and two techniques reduce hallucinations in Claude's outputs: grounding responses in direct quotes and verifying claims with citations. He can ask for both in the prompt, for example:

```
Quote the rulebook passages that apply, and base your ruling on them.
Cite a supporting passage for each claim you make.
```

Quotes tie the ruling to the actual wording, and citations make each claim checkable. A third technique is allowing Claude to express uncertainty. All three are covered at https://platform.claude.com/docs/en/test-and-evaluate/strengthen-guardrails/reduce-hallucinations.